Code Mode, the experimental Claude Code feature in which Claude writes JavaScript that makes several tool calls in one step, turns several other capabilities unavailable. With it on, a user can't use Remote Control, Claude in Chrome, computer use, or MCP events. Connectors are limited as well: file transfers can't be used to send files. Code Mode is off by default, so these limits apply only to sessions where it has been turned on.